**CloudFormation stack for our EFS bucket drifted and Anthropic lost access. Update the stack, or spin up a fresh one?**

*I've repaired plenty of stacks before. Usually a stack update puts the IAM roles back.*

Do neither here. For a customer-owned Amazon S3 bucket in Enterprise Frontier Safeguards (beta) that was set up with CloudFormation, three actions are off the table when something has removed Anthropic's access:

- deleting the stack
- updating the stack
- creating a second stack for the same bucket

Contact your Anthropic account team at once instead. Speed matters, because while Anthropic can't write to a bucket that holds Sealed Safety Data, it retries the writes for a limited time only.